`enableRbacAuthorization` and `enablePurgeProtection` are two Azure Key Vault properties that must both be `true` on a vault holding a customer-managed encryption key (CMEK) for Claude. The first turns on RBAC authorization and the second turns on purge protection. This command reports both:

```bash
az keyvault show --name <your-vault-name> \
  --query "{rbac:properties.enableRbacAuthorization, purge:properties.enablePurgeProtection}"
```

When `purge` comes back as `false` or `null`, turn purge protection on first. You can't turn it off again.